**Three groups of tools in the Ambiguous plugin for Claude, compared**

Ambiguous, a workspace for human-AI collaboration, publishes a list of tools on its plugin page in the Claude marketplace. A tool here is a named action that the plugin offers. The table sorts some of those tools by the subject that each name points to.

| Group | Subject | Tools |
|---|---|---|
| Spreadsheets, slides and tasks | Spreadsheets | `add_sheet_column`, `add_sheet_rows`, `add_sheet_tab`, `add_conditional_format` |
| | Slides | `add_slide` |
| | Tasks | `add_task_attachment`, `add_task_comment_reaction` |
| CRM, mail and collaboration | CRM (customer relationship management) | `add_deal_line_item`, `add_pipeline_member` |
| | Mail | `add_forwarding_address`, `add_mail_thread_comment_reaction` |
| | Membership | `add_shared_drive_member`, `add_team_member` |
| | Activity | `ack_mentions_activity`, `ack_thread_activity` |
| Admin | Integrations | `admin_integrations_list`, `admin_integration_update`, `admin_integration_delete`, `admin_integrations_slack_channels` |
| | Invites | `admin_invites_list`, `admin_invite_resend`, `admin_invite_delete` |
| | Mail suppression | `admin_mail_suppression_create` |

The groups differ in how their names are built. Every spreadsheet, slide and task tool shown here starts with `add_`. The CRM, mail and collaboration group mostly shares that prefix, apart from the two activity tools, which start with `ack_`. The admin tools start with `admin_`, and most of them put the action last, as in `_list`, `_update`, `_delete`, `_resend` and `_create`.

Among the admin tools, the two that end in `_list` use plural nouns (`integrations`, `invites`). The update, delete and resend tools use singular ones (`integration`, `invite`).